**What AI Fluency for Small Businesses covers, and how its quiz reflects it**

AI Fluency for Small Businesses is a course on Claude Academy. It works with a framework called the 4D Framework, together with that framework's loops, and it applies them to three areas: research, business data and everyday workflows. Alongside that applied material, the course gives guidance on AI use policies.

The course closes with a final quiz of 7 questions. Those questions return to material from the course itself, and they fall under three headings:

1. The 4D Framework and its loops.
2. The way the course puts the framework and its loops to work on research, on business data and on everyday workflows.
3. The course's guidance on AI use policies.

The first heading concerns the framework as such, while the second concerns its application. A learner who can recall the 4D Framework but passed over how the course uses it with business data has prepared for only part of the quiz. The same holds for someone who studied the three application areas closely and skipped the policy guidance, because AI use policies are among the topics that the 7 questions revisit.